# Forum thread: reusing one Terraform module for a second client organization

**Priya asked:** I built workspaces and memberships for client A with the Anthropic Terraform provider on the Claude API. Client B gave me a service account key scoped to their whole organization. Can I change the organization in my existing configuration, apply, and have it invite their staff and add everyone to the workspace?

**Reply 1, on the switch:** Be careful with what the configuration already manages for client A. The provider may stop with `Resource belongs to another organization`. If instead the plan wants to create resources again and you apply it, client A's originals end up outside Terraform.

**Reply 2, on the key:** An organization-scoped personal or service account key is handled as an organization-level credential unless your block names a workspace:

```hcl
provider "anthropic" {
  organization_id = "00000000-0000-0000-0000-000000000000"
  workspace_id    = "wrkspc_00000000000000000000000"
}
```

With that line, the key acts in the named workspace and can additionally manage the organization resources that accept it. You get an error if the key has no use of that workspace.

**Reply 3, on invites:** The organization resources don't send them. They handle workspaces and their members, service accounts, federation rules, encryption keys and OpenTelemetry destinations. Invites, Developer API keys and usage reports go through direct Admin API calls.

**Reply 4, on "everyone":** Filter your list. `anthropic_workspace_member` suits people whose organization role is user, developer or similar, and destroying it removes them again. Skip organization admins and billing members. They have a role in each workspace already, and the API rejects both adding and removing them.